**Effort level lock in Claude Code**

The effort level lock is an administrative control in Claude Code, announced in Anthropic's Claude changelog on Dec 8, 2026. It lets admins pick one effort level and apply it to every member of their organization. The lock is set through managed settings, and once it is in place, everyone in the organization works in Claude Code at the level the admins selected. The changelog entry, titled "Admins can now lock effort level in Claude Code," is filed under the IT and admins department.